**Q: I've used `headers` for remote servers. How do credentials reach a stdio MCP server, say a database one launched with a command, in a Claude Code plugin?**

They travel as environment variables. The plugin-dev toolkit's mcp-integration authentication reference passes them through the `env` object of the server entry, next to `command` and `args`:

```json
{
  "database": {
    "command": "python",
    "args": ["-m", "mcp_server_db"],
    "env": {
      "DATABASE_URL": "${DATABASE_URL}",
      "DB_USER": "${DB_USER}",
      "DB_PASSWORD": "${DB_PASSWORD}"
    }
  }
}
```

Each `${...}` reference names a variable that the user sets in their own shell, for example `export DB_USER="myuser"`.